**`advisorModel` and API providers in Claude Code**

`advisorModel`, the Claude Code key that picks the model answering the server-side advisor tool, depends on which provider you use. It has no effect on providers where the advisor isn't available, such as Amazon Bedrock. On Claude Platform on AWS or Claude Models on Google Cloud (Anthropic managed), the key requires Claude Code v2.1.300 or later. The advisor is deprecated and turns off starting in January 2027.